The Marketing plugin is optional when building a campaign brief in Claude Cowork. Its /campaign-plan command offers a structured starting point, but the workflow doesn't depend on it. If an admin manages plugins and this one isn't available yet, the user skips adding it and gives Claude a plain prompt asking for the brief and kickoff deck, which works without the plugin.